**With Claude's async tools, I can just check `status` to see whether a result is a progress update, right?**

No, that field won't separate them. On the Messages API, the first `tool_result` that makes a call async has `status` set to `"running"`, and a later progress update for the same call has `"running"` too. A check on `status` gives the same answer for both.

The distinction still matters to the code that adds results to `messages`. In Anthropic's reference Python loop that function is called `add_results`, and once you add progress updates it has to recognize which kind it is handling. Your application already keeps track of running calls by `tool_use` id, so you could, for example, also record there whether a call's first running result has been added.